**Diagnostic attributes of a Messages API response (Anthropic Python SDK)**

`response.id`, `response.stop_reason`, `response.model` and `response.content` are four attributes for inspecting a Claude Messages API response. The first is an ID of the form `msg_...`, such as `msg_011Cfdj5KspNpopEXyAhbhct`. The others give the stop reason (for example `tool_use`), the model (for example `claude-sonnet-5-5`) and the list of content blocks. A `tool_use` block within that list, representing a tool request, has its own ID of the form `toolu_...`.

```python
print(f"Response ID: {response.id}")
print(f"Stop reason: {response.stop_reason}")
print(f"Model: {response.model}")
print(f"Content blocks: {len(response.content)} blocks")
```